**Why the Configuration File Matters in the product-legal Plugin**

The product-legal plugin in Anthropic's claude-for-legal repository acts as product counsel. It carries out launch reviews, feature risk assessments and marketing claim checks, measuring each against the company's risk calibration and house framework. It also keeps three records: a practice profile (review framework, risk calibration and escalation matrix), an archive of launch reviews and a log of marketing claims.

All of this rests on a plain-text CLAUDE.md file that the plugin's cold-start interview writes and that the plugin reads every time. Any answer given in the interview can be changed later. The cold-start-interview skill explains that because each command draws on this file, a generic configuration produces generic output. What turns the plugin into a tool that knows the house framework, by the skill's account, is being told what the company treats as a P0 blocker and what it treats as only an FYI. More specific answers yield more tailored outputs.

The skill restricts where the file's content may come from. Claude is told not to pre-populate the interview from `~/CLAUDE.md` or `~/user.md` in the home directory, from personal Claude history, from other conversations or from other personal memory. Typed answers and documents the user pastes or points to are the only inputs. A detail mentioned earlier in the same conversation can be used only after Claude asks, and nothing is added unless the user types or approves it.

Accuracy is guarded as well. When a user gives a rule citation, statute number, case name, deadline, threshold, jurisdiction or registration number that Claude can sanity-check, the skill has Claude check it before recording it. A conflict is raised with the tag `[premise flagged — verify]` and a request to confirm. The stated reason is that a wrong fact in CLAUDE.md propagates into every future output.